Before the monthly review, Grace, a finance analyst at a pet-supplies company, needs two answers about the firm's Amazon advertising: how much ad spending it takes to produce sales, and which phrases shoppers typed that led to the ads. Her colleague in marketing works in Claude, and Grace asks whether those numbers can come from there.

Amazon Ads by Markifact, a plugin listed in the Claude marketplace, covers both requests. Markifact's listing says its Amazon Ads MCP runs ACoS reports and search term reports. ACoS, short for advertising cost of sales, speaks to Grace's first question, and a search term report speaks to her second. Reporting is one of the plugin's three stated jobs, alongside creating and managing Amazon Ads in Claude, so her colleague could run both report types through the plugin ahead of the review.